**Q: We have a Microsoft Azure commitment. I've heard that using Claude in Microsoft Foundry counts against it. Is that right?**

Yes. Claude models in Microsoft Foundry are eligible for the Microsoft Azure Consumption Commitment, abbreviated MACC. The condition is that the customer has a Microsoft Azure commitment; for those customers, Claude usage counts toward their MACC. Since your company holds one, your Claude usage in Microsoft Foundry would count. Anthropic lists this eligibility under the heading "Unified procurement" on its Claude in Microsoft Foundry page. The usage itself is itemized with your other services on the Azure invoice.